**Watching individual MCP resources for updates**

Learning when particular resources change used to involve the `resources/subscribe` RPC in the Model Context Protocol (MCP). Under SEP-2575 ("Make MCP Stateless", Final, created 2025-06-18), the client instead lists the resource URIs when it opens a long-lived channel with `subscriptions/listen`, and it then receives `notifications/resources/updated` for those URIs. The list goes in the `resourceSubscriptions` field of the `notifications` object:

```json
"notifications": {
  "resourceSubscriptions": ["<resource URI>"]
}
```

The current specification covers any change made after the SEP's finalization.